Because win rates differ enormously from one industry to another, a 20% cutoff for green status needs the business owner's confirmation. That is why the value is labeled "confirm with owner". Beneath it, the default range of 10% to 20% is yellow, and anything under 10% is red. These are the win rate thresholds in the funnel conversion view of growth-pulse, a skill in the small-business plugin that Anthropic publishes in anthropics/knowledge-work-plugins.